**A note for a new teammate: trying self-hosted Claude Managed Agents on your MacBook**

Welcome, Ines. Here are four things to know before you start a local worker, the process that claims sessions and runs them on your machine.

First, the feature is in beta under the header `managed-agents-2026-04-01`, on both the Claude API and Claude Platform on AWS.

Second, test sessions don't vanish. A session is a stateful resource, and its transcript stays until someone deletes it. Managed Agents has no ZDR eligibility, with one exception: self-hosted Managed Agents under Legacy ZDR.

Third, check your agent's model ID against the supported set. The version 5 models are `claude-fable-5-2`, `claude-mythos-5-2`, `claude-fable-5-1`, `claude-mythos-5-1`, `claude-fable-5`, `claude-mythos-5`, `claude-opus-5-6`, `claude-opus-5-5`, `claude-opus-5`, `claude-sonnet-5-6`, `claude-sonnet-5-5`, `claude-sonnet-5` and `claude-haiku-5-5`. The version 4 models are `claude-opus-4-8`, `claude-opus-4-7`, `claude-opus-4-6`, `claude-sonnet-4-6`, `claude-opus-4-5-20251101` and `claude-haiku-4-5-20251001`. `claude-mythos-preview` is supported as well.

Fourth, sample workers point at `/workspace`, and your Mac won't let `mkdir` create it because the root volume is read-only. Make a directory under your home folder and print its location:

```bash
mkdir ~/workspace
echo ~/workspace
```

Whatever the second command prints is what belongs in `workdir` on the Python SDK's `EnvironmentWorker`. Don't pass `"~/workspace"` as written; the SDK performs no expansion of `~`. The directory has to exist, and be writable by your user, before the worker starts.